**One location or many: what graph context changed**

Wapakoneta, Purdue University, West Point and Tranquility Base all appeared when `claude-sonnet-5-5` was asked, with no graph, about locations tied to Apollo 11 people. Those places came from pretraining. Supplied with graph edges, the same model reported only the Moon as directly linked, citing `(Buzz Aldrin) --[walked on]--> (Moon)`. It classed Kennedy Space Center as an indirect link that runs through the Apollo program, and it stated that no edge connects Michael Collins directly to a location. This side-by-side run is the Apollo 11 query example in the Claude Cookbook's knowledge graph guide.